`resource_metadata` is the parameter in an MCP server's `WWW-Authenticate` header that starts Claude's discovery of where to sign a user in after a `401`. Claude has nothing about the server hard-coded. It fetches this URL and receives the protected resource metadata, a small JSON document defined by RFC 9728 that names the MCP endpoint as the `resource` and lists the authorization server issuing tokens for it. Next, Claude fetches that authorization server's RFC 8414 metadata, which gives the `/authorize` and `/token` endpoints.

```http
WWW-Authenticate: Bearer error="invalid_token", resource_metadata="https://example.com/.well-known/oauth-protected-resource/mcp"
```